The Create key dialog in the Claude Console collects the settings for a new Anthropic API key. It can include four fields: Name, Expires, Linked account, and Scope. A given user might not see all four, since the fields displayed depend on that user's organization and on the user's role.